**Profile: the enterprise respondent in the 2026 State of AI Agents Report**

Enterprises are the largest of the three segments by company size in the 2026 State of AI Agents Report on claude.com, the others being Mid-Market and Startups & SMBs (small and mid-sized businesses). Their answers form a distinct pattern.

Start with what concerned them about deploying agents. Security or compliance was cited by 44% of enterprises as a challenge encountered or anticipated, more than the 40% of mid-market companies or the 36% of startups and SMBs. Cost of implementation ran the opposite way, troubling 40% of enterprises, 43% of the mid-market and 48% of startups and SMBs.

Enterprises were also the likeliest to report two shifts in employee time since deploying agents. More strategic or creative work was reported by 70%, ahead of the mid-market at 65% and startups and SMBs at 57%. For learning new skills, the figures were 74%, 71% and 63%. The report interprets its findings on employee time as suggesting that agents elevate work rather than mainly displacing it: execution goes to agents, while people attend to judgment, relationships and learning. Its recommended measure goes beyond task completion rates to whether staff are taking on progressively higher-leverage problems.

The report gives enterprise optimism about agents special weight. Large organizations typically have long evaluation cycles, strict governance requirements and a high bar for proof of value, so their confidence suggests to the authors that results have come at scale, beyond pilots. The report also argues that enterprise adoption pushes vendor investment into security, compliance and integration capabilities, from which organizations of every size eventually benefit.